Read-only access to data, and visibility into nothing beyond the user's own captured leads and capture setup, are two limits that one Claude marketplace listing claims for its connector. By that listing's account, each tool that touches data only reads it, which the listing calls being read by default. The connector in question is Mojo — Pocket Capture, which works with field lead capture.